**Q: Hunting through the Python SDK for where agents get created. I want a coding helper on the latest Opus in Claude Managed Agents. Which method is it?**

Look under the beta namespace: the method is `client.beta.agents.create`. Claude Managed Agents is in beta (header `managed-agents-2026-04-01`), and the newest Claude Opus model is `claude-opus-5-6`. With `client` as your configured SDK client:

```python
agent = client.beta.agents.create(
    name="Coding Assistant",
    model="claude-opus-5-6",
    system="You are a helpful coding agent.",
    tools=[
        {"type": "agent_toolset_20260401"},
    ],
)
```

`name` is a human-readable label, `system` sets the persona, and the `tools` entry attaches the pre-built toolset for writing code, reading files, searching the web and more. That toolset uses the `always_allow` permission policy unless you configure another. On Amazon Bedrock, parts of agent setup differ.